**Q: My agent's `write` call into `/mnt/memory/style-guide/` was refused. The directory permissions look fine. I'm on Claude Managed Agents with a self-hosted worker.**

Check how the memory store was attached to the session. In a Claude Managed Agents (beta) self-hosted sandbox, a store attached with `access: "read_only"` gets two protections. The agent's `write` and `edit` tools decline to modify any file inside that store's directory. The worker, the process on your host that downloads stores and syncs them, also never uploads anything from that directory.

Those refusals cover only `write` and `edit`. A `bash` command can still alter the local files, though such changes never reach the store. If the agent should save memories there, attach the store with `access: "read_write"`.